An e-scooter operator runs an agent at 3 a.m. to plan battery swaps. Its developer is searching for the number of minutes after which an unanswered approval request gives up, so the job can move on alone.

A paused session in Claude Managed Agents (beta) waits indefinitely. Pauses come from permission policies: `always_ask` holds a call for approval, and `auto` can pause one after the server evaluates it. An unattended session therefore needs a client that either answers paused calls or interrupts the session. Answering means real review, for example by showing the call to the on-duty supervisor; allowing everything unseen equals `always_allow`.

Sessions with async tools behave differently in one respect: a call waiting for approval does not stop the agent's other work, so route planning could continue while one call is held.